**Q: Say the market-researcher agent from anthropics/financial-services puts an interesting company on its ideas shortlist and we want a model built for just that one name. How does that get passed along?**

It goes through a handoff to another agent. To model a single name surfaced in the ideas shortlist, the `market-researcher` managed-agent template emits a `handoff_request` for `model-builder`. The repository's script `scripts/orchestrate.py` then routes that request as a new steering event, the kind of message that starts an agent's work.

The template's own pipeline runs from a sector or theme through industry overview, competitive landscape, peer comps and ideas shortlist to a research note. Modeling an individual company from that shortlist is handed to `model-builder`.